**What are the "4Ds" in the Claude Academy K-12 AI course?**

They are Delegation, Description, Discernment, and Diligence. Claude Academy's course AI Fluency for K-12 Educators calls these four its competencies, and using all of them together on a task with AI is the 4D workflow. Learners first practice each D separately. The lesson "Tying it all together" then combines the four on a real task taken from the educator's own work, and it ends with a debrief on how each competency played out.